**Q: Our program staff aren't developers. I assumed Claude for Government was only a coding tool, so it wouldn't help them. Am I wrong?**

You are, because Claude for Government, Anthropic's platform for federal and state agencies, covers everyday agency work as well as software. Claude works directly with files on the desktop, which lets staff use skills, plugins and projects for memo creation, RFP (request for proposals) reviews, casework and other tasks. Coding is the other part of the offering: with Claude Code, public sector teams can build and modernize the software systems that underpin public services. Your program staff would fit the first use, working on desktop files, while an engineering team at the same agency could use Claude Code.